**Identifying the parent channel or workspace behind `enabled`**

Whether Claude is on in a Slack channel can be decided at a parent channel or at the workspace, and the Anthropic Terraform provider identifies each with its own prefix. A parent channel's identifier begins with `slch_`, while a workspace's begins with `slws_`. In the `anthropic_beta_claude_tag_slack_channels` data source, the parent's value is `slack_channel_id` within `items.sources.enabled.slack_parent_channel`, and the workspace's value is `slack_workspace_id` within `items.sources.enabled.slack_workspace`.

```hcl
output "enabled_workspace_level" {
  value = data.anthropic_beta_claude_tag_slack_channels.example.items[0].sources.enabled.slack_workspace
}
```